**An upgrade that needs more than a new model name**

A language-tutoring app rewrites its instructions to Claude whenever a student levels up, swaps the available tools mid-lesson, and tidies old turns in the chat. For quick vocabulary drills it also disables thinking. The app uses Claude Opus 5.5 and Claude Sonnet 5.5, and the developer plans to move both to version 5.6.

These habits are the ones that can break. Code written for Claude Opus 5.5 can fail on Claude Opus 5.6 (`claude-opus-5-6`) if, for example, it edits a conversation's system prompt, tools, or earlier messages. Claude Sonnet 5.5 code faces the same risks on Claude Sonnet 5.6 (`claude-sonnet-5-6`), plus another: turning thinking off, since thinking is always on for Claude Sonnet 5.6.

Each new model has its own migration checklist. The developer works through the Claude Opus 5.6 checklist and the Claude Sonnet 5.6 checklist before switching.